**The Cloud environments admin page**

The **Cloud environments** page in admin settings (claude.ai/admin-settings) is where an Owner on a Team or Enterprise plan creates, edits and archives shared Claude Code cloud environments. Each one has a name, a network access level, environment variables in `.env` format, and a setup script. In the environment selector, a shared environment's settings icon opens a summary of its configuration, and that summary is read-only for every member, Owners included.